**Q: Three setup tokens were created for our Claude Enterprise MCP tunnel. If an Owner revokes them, do the CAs they added disappear too?**

They stay. Revoking a setup token doesn't remove a certificate authority (CA) that the token added to the tunnel, so revocation is paired with a fingerprint check. Do these steps once for each of your three tokens:

1. Have an Owner revoke the token under **Setup tokens** on the tunnel's page, if it isn't revoked already.
2. Print the CA fingerprint of every install of the tunnel.
3. Ask the Owner to compare those fingerprints with **Certificates** on the tunnel's page.

A tunnel that never had a setup token created for it skips these steps entirely.